No upload call is needed to give Claude Code a workflow of your own. Put a folder with a `SKILL.md` file into the personal location (`~/.claude/skills/`) or the project location (`.claude/skills/`), and it gets picked up on its own when relevant. Developers coming from the Claude API may expect to send the package to an endpoint first, because custom Agent Skills there go through the Skills API at `/v1/skills`; that requirement belongs to the API and not to Claude Code.